**The Microsoft 365 connector at `microsoft365.mcp.claude.com`**

The Microsoft 365 connector, hosted by Anthropic at `microsoft365.mcp.claude.com`, is unsupported in the Claude for M365 Office add-ins when they run on a third-party platform: Amazon Bedrock, Google Cloud Vertex AI, Microsoft Foundry, or an LLM gateway. An admin who adds it to `mcp_servers`, where the add-in's MCP servers are listed, gives users an entry they can't connect to. No setting on the organization's side changes this outcome, so omit the connector from `mcp_servers`.